**Whose identity does the agent present?**

While sketching the login flow for a crop-monitoring product, an architect gets stuck: the irrigation agent has no human user behind it, so what should it show the authorization server that guards the farm-sensor MCP server?

On self-hosted Claude Managed Agents, workload authorization grants (beta) answer this in two moves. First, the self-hosted server signs a grant. A grant is a short-lived JSON Web Token (JWT), and it identifies the agent, not a user. Second, the server trades that grant at the authorization server that protects the MCP server and gets an OAuth access token in return. The architect's diagram therefore needs the agent's identity where a user's would usually go, and the exchange is done by the Claude Managed Agents server itself.